After a merger, a garden-supply retailer is moving its plant-care advisor from Microsoft Foundry (hosted on Anthropic) to Claude Models on Google Cloud (Anthropic managed). The advisor uses Claude Mythos 5.2 to run one script that checks dozens of species records, and the team fears having to choose another model.

No change is needed on that count. The advisor relies on programmatic tool calling, where Claude calls tools from code in a code execution container via the Messages API (code execution tool version `code_execution_20260120` or later). Both platforms share a single list of 18 supported models for it.

That list includes Claude Mythos 5.2, Claude Mythos 5.1 and Claude Mythos 5, alongside the Fable, Opus, Sonnet and Haiku models supported everywhere. It matches the Claude API's list with one omission: Claude Mythos Preview.